**Symbols and relations: the design of Serena's toolkit**

A program is more than a sequence of lines. It contains symbols, which are named elements such as classes, functions and methods, and those symbols refer to one another. Serena, an MCP (Model Context Protocol) server offered as a plugin for Claude, organizes its tools around these elements. Its marketplace listing says that the toolkit exploits the relational structure of code to help Claude work effectively on complex projects.

The tools named in the listing fall into two groups.

| Group | Named tools |
|---|---|
| Symbol-level code extraction | `find_symbol`, `find_referencing_symbols` |
| Precision editing | `insert_after_symbol` |

These names are given as examples of each group, so the table is not a full inventory of the plugin. Alongside extraction and editing, the listing counts a third key feature: interaction with the codebase that it describes as token-efficient. Tokens are the pieces of text that a language model processes.

For precise code understanding, Serena draws on its integration with the Language Server Protocol, a protocol through which development tools obtain language-specific information about code. The server supports more than 30 programming languages. C++, Go, Java, JavaScript, Python, Rust and TypeScript are among them, so a project written in any of those seven falls within Serena's stated coverage.